**Keeping a marketplace checkout when its host can't be reached**

Working offline with an auto-updating plugin marketplace, Claude Code's catalog of plugins, leads to a failed re-clone in every session. You can stop the attempt and stay on the copy you already have. Add the marketplace while you have a connection first, because Claude Code skips the re-clone only when `.claude-plugin/marketplace.json` is already in the checkout; missing or half-finished clones are still attempted. The environment variable for this is `CLAUDE_CODE_PLUGIN_KEEP_MARKETPLACE_ON_FAILURE`.

Bash or Zsh:

```bash
export CLAUDE_CODE_PLUGIN_KEEP_MARKETPLACE_ON_FAILURE=1
```

PowerShell:

```powershell
$env:CLAUDE_CODE_PLUGIN_KEEP_MARKETPLACE_ON_FAILURE = "1"
```